A theater group's IT lead sends colleagues a link so they can hand over logins for Claude to use from Slack. He tracks "sent in, accepted, turned down" on a whiteboard and wants a status page instead.

The Claude Tag Activity Feed records each step for a credential submitted for approval through a setup link in claude.ai:

| Step | Event |
| --- | --- |
| Submitted | `ccr_agent_proxy_provisioning_link_submitted` |
| Approved | `ccr_agent_proxy_provisioning_link_enabled` |
| Rejected | `ccr_agent_proxy_provisioning_credential_rejected` |

The names aren't parallel: approval ends in `link_enabled`, and rejection uses `credential_rejected`, so a filter on the prefix `ccr_agent_proxy_provisioning_link_` would miss rejections. The status page should match all three exact names. Steps are recorded only while the Compliance API is on for the organization. The Claude Tag API is a beta for Claude Enterprise organizations only.